`always_ask` is the permission policy to set on any Claude Managed Agents tool whose calls a person must review before they run. The `auto` policy is not a human checkpoint: a call that the server determines to be safe runs before anyone sees it, and its effects may not be reversible. The two can be combined in one toolset, as in this entry, where `bash` waits for approval and the default is `auto`:

```json
{
  "type": "agent_toolset_20260401",
  "default_config": { "permission_policy": { "type": "auto" } },
  "configs": [
    { "name": "bash", "permission_policy": { "type": "always_ask" } },
    { "name": "web_fetch", "enabled": false },
    { "name": "web_search", "enabled": false }
  ]
}
```